**Q: `ExpiresAt` came back null on a Claude Files API upload in my C# app. Did something go wrong with the request?**

Nothing went wrong. When you use `client.Files` with no beta header (Anthropic C# SDK 12.41.0 or later), `FileMetadata.ExpiresAt` is `null` for a file that has no expiry. You get an expiry by setting `ExpiresInSeconds` on the `FileUploadParams` at upload time.

```csharp
// meta is the FileMetadata returned by client.Files.Upload
if (meta.ExpiresAt == null)
{
    Console.WriteLine($"{meta.ID} has no expiry");
}
```

Older code behaves differently. Requests that send the `files-api-2025-04-14` beta header get the expiry field back only when an expiry is set. The Files API is out of beta, so drop that header and use `client.Files` without it.